**Q: Surely a minor adverse event that's clearly unrelated to the study product can stay off the forms? Checking against the anthropics/healthcare clinical trial protocol template.**

It cannot under the template's customizable example text for section 8.3.4, in the clinical-trial-protocol skill of Anthropic's anthropics/healthcare repository. All adverse events occurring on study must be documented regardless of relationship and are followed to adequate resolution. Events not meeting serious adverse event criteria, including local and systemic reactions, are captured on the appropriate case report form (CRF). The information collected includes the event description, time of onset, the clinician's assessment of severity, relationship to study product, and time of resolution or stabilization. Relationship is assessed only by those with the training and authority to make a diagnosis.